**Q: In Claude Code's vim mode, what's the difference between `s`, `S` and `r`? And is there a "change" operator?**

`r{char}` swaps the character under your cursor for the one you type, so `rx` turns it into an `x`. The two substitute commands also put you in INSERT mode: lowercase `s` first deletes the character under the cursor, and uppercase `S` first clears the whole line.

The change operator exists as well. Use `cc` for the line, `C` for everything from the cursor to the line's end, and `cw`, `ce` or `cb` for a word, to the end of the word, or backward.

All of these are NORMAL-mode commands in Claude Code's vim editor mode, which you switch on through `/config` → Editor mode. Press `Esc` from INSERT mode to reach NORMAL mode.